**Q: Quick check: Zoom's classic scope for text messages does nothing except send one, correct?**

Correct, going by the classic OAuth scopes reference in the Zoom plugin's oauth skill (`partner-built/zoom-plugin` in anthropics/knowledge-work-plugins). The scope is `contact_center_sms:write:admin`, and its description is simply "send sms". It is the only scope in the SMS category, and it has exactly one associated API, Send an SMS. No other API appears under it, so an app that needs to call Send an SMS is the case this Zoom scope is listed for.